**Five research threads at once, five reports back**

A lead agent has five topics to investigate and must still have room to combine the findings. If each topic goes to a separate worker, the five proceed side by side in the same container, each beginning with a fresh context window. The pages a worker reads stay in that worker's context, and the lead sees only the report. Claude Managed Agents (beta) provides this as a multiagent session, with the lead known as the coordinator and the workers as subagents.